**Two requests reach the help desk**

Grace handles IT support for a logistics company on the Claude Enterprise plan. One dispatcher says she cannot make the kind of shared board that a friend at another company uses in Claude. An account manager says he cannot let a customer open his deck.

Both tickets concern artifacts, the docs, decks, boards and other work that Claude builds beside a chat and hosts on shareable pages. On Claude Team and Enterprise plans, an owner of the organization makes two decisions: which kinds of artifacts members can use, and whether they can share outside the organization.

A kind that the plan includes, such as Claude Whiteboards (in beta), may therefore be unavailable to members. Grace takes both requests to an organization owner. If outside sharing is allowed, an invited customer still needs a Claude account.